**Q: My prompt reads fine to me, but I built the app. How can I spot what Claude isn't being told?**

Picture handing the prompt to a colleague who has never seen your app and who has to do the task from the prompt alone. If they would be confused, Claude will be too. List what they would ask before writing a word, then answer each question in the part of the prompt where it belongs. "Is this a text or an email?" goes under context. "How long should it be?" goes under output format. "Should it give advice?" goes under constraints, meaning what the reply must stick to or leave out. The exercise is especially useful for Claude Platform apps that send replies to users with no review.